# How the Claude prompt cache matches, and what a mismatch costs

The prompt cache in the Claude API works by prefix matching. It compares a request with cached content byte for byte, in a fixed order: tools first, the system prompt second, and messages last. Because the match has to be exact, a change at any position invalidates everything that follows it. An edited tool definition sits at the very front of that order, so the system prompt and the messages behind it lose their match too.

Prompt text is not the only thing that matters. Changes that invalidate the cache include these:

- a different `effort` value
- a different thinking configuration
- a different `speed` setting
- an edited system prompt
- an edited tool definition

With structured outputs, changing the output format invalidates the cache for that conversation as well.

After an invalidation, the affected part of the prefix is written to the cache again where it would otherwise have been read. Writing to the 5-minute cache is billed at 1.25x the input price. Reading costs a small fraction of the input price, and that fraction depends on the model, so the penalty for a mismatch does too. At list prices:

| Models | Cache read, as a multiple of the input price | 5-minute write compared with a read |
| --- | --- | --- |
| Claude Fable 5.2, Claude Mythos 5.2, Claude Fable 5.1, Claude Mythos 5.1 | 0.025x | 50 times |
| Claude Opus 5.5, Claude Sonnet 5.5 | 0.05x | 25 times |
| Claude Haiku 5.5 | 0.1x | 12.5 times |

The models with the lowest read multiplier have the widest gap between a write and a read.